**Q: Why would Anthropic restrict the models my App Attest app can call when it bills the same organization that already has special access?**

The reason is who ends up holding the app: anyone can install it. An iOS or macOS app that authenticates to the Claude API with App Attest can therefore call any Claude model that is available to all customers, and nothing beyond that.

Two things are excluded: relaxed safeguards, and models that need special access, such as Claude Mythos models. The exclusion holds even if your organization was granted that access through the Cyber Verification Program or a similar program. Plan the app's features around a model that every customer can use.